**Q: Our PAC script names the proxy simply as `proxy-server`, with no domain. Can the Claude Desktop on 3P sandbox resolve a short name like that?**

It can use the device's DNS search domains to do so. Inside the sandbox, where task commands execute on macOS and Windows with their own copy of the PAC (proxy auto-configuration) script, a host name with no dot in it is looked up under those search domains when the name alone doesn't resolve. A proxy called `proxy-server` qualifies.

A name that contains a dot is treated differently: it is looked up exactly as written. Any dotted proxy name in your script therefore has to resolve in that form.